**How does Claude Cowork actually get at my files and at websites? Does the desktop app need to stay running?**

Yes, keep it open. For a Claude Cowork task that you start from the Claude Desktop app, there are two separate paths. Local files, such as a folder of PowerPoint board decks, are read through the desktop app, and that access works while the app is open. Websites are reached through Claude in Chrome, which lets Claude open a site in your browser.

So a task that compares revenue from your decks with GDP figures from FRED, an economic data site, uses both paths: the desktop app for the decks and Claude in Chrome for FRED. Claude then combines what it gathered into one deliverable.